**Do the table, JSON and report of a plugin eval agree?**

A plugin author might see a score in the summary table and wonder whether the saved files were built from something else. They were not. In Claude Code, one set of result data from a `claude plugin eval` run feeds the summary table, the JSON document and the HTML report alike. Whichever of the three you consult, it describes that same run's results.